To keep a session summary current in a Claude Agent SDK `SessionStore`, the adapter processes every batch that arrives in `append`, apart from batches with a `subpath` in their key; those are left out so that subagent transcripts stay out of the main session's summary. The processing is done by an exported helper, `fold_session_summary` in Python and `foldSessionSummary` in TypeScript, which produces `SessionSummaryEntry` values. It leaves `mtime` to you. At the moment of persisting, overwrite `mtime` on the entry Python returns, or supply `options.mtime` in TypeScript.